**Q: We cloned the config from one self-hosted Claude Managed Agents deployment to create another tenant's. Both use the same identity provider and model gateway. Which values shouldn't be copies?**

For those two shared services, change two settings. The first is `audiences` in the single sign-on setup: every deployment needs entries that appear in no other deployment's list, which makes it refuse tokens meant for the others. The second concerns the model gateway that forwards your model calls to a provider. Under `inference.headers`, give each deployment its own value for a header such as `x-tenant-id`, so the gateway can tell which deployment a call came from. Beyond those, each tenant's deployment also needs its own database, server API key, and workers.